The Sent connector listing in the Claude marketplace states the limit of Claude's access: "Claude can access only the Sent organization and Sender Profile you authorize." Sent is a connector for sending and managing customer messages over SMS, WhatsApp and RCS, and a Sender Profile is one of the profiles kept for an organization in Sent.